**From each need in the MCP auth flow to its standard**

Protecting a Model Context Protocol (MCP) server over HTTP draws on eight standards. The overall framework is OAuth 2.1. Metadata about the protected server follows RFC 9728, while metadata about the authorization server follows RFC 8414 or, alternatively, OpenID Connect Discovery 1.0. Indicating the target resource is RFC 8707, and identifying the issuer is RFC 9207. Client IDs in URL form come from the OAuth Client ID Metadata Document, and bearer token usage comes from RFC 6750.